The `ant` CLI is Anthropic's command-line tool, developed in the anthropics/anthropic-cli repository. Its initial release was version 1.0.0, dated 2026-04-08. Updates followed quickly: version 1.1.0 came out the next day, on 2026-04-09, and version 1.2.0 arrived on 2026-04-16 with API support for the claude-opus-4-7 model, token budgets and user_profiles.